S&P - Deterministic Retrieval, Kensho's plugin for S&P Global data in the Claude marketplace, has four tools for earnings and transcripts. Three concern earnings: `get_earnings_from_identifiers`, `get_latest_earnings_from_identifiers` and `get_next_earnings_from_identifiers`. The fourth, `get_transcript_from_key_dev_id`, concerns transcripts, and its name ends in `_from_key_dev_id` where the earnings tools use `_from_identifiers`.